# Choosing a SearchFit SEO Command

SearchFit SEO is a search engine optimization (SEO) plugin for Claude Code. This guide matches common needs to its six named slash commands.

| If you need | Run | What it does |
|---|---|---|
| A fast check of one page | `/seo-check` | Evaluates any HTML page for SEO and scores it |
| Structured data | `/generate-schema` | Writes JSON-LD that is ready to paste |
| Organized keywords | `/keyword-cluster` | Groups keywords by intent and maps them to content types |
| New articles | `/create-topic` and `/create-content` | Research topics and generate SEO-optimized articles |
| Other languages | `/translate-content` | Handles multilingual localization |

Two commands have details worth checking first. The keyword list given to `/keyword-cluster` is comma-separated. The schema types that `/generate-schema` supports include HowTo, FAQ, Product and Article, with more beyond those four.

Some needs are covered by skills. SearchFit SEO has 11 of them, and all are auto-activating: AI visibility tracking, broken link detection, content briefs, content strategy, content translation, internal linking, keyword clustering, on-page optimization, schema markup, SEO audit and technical SEO.

According to its listing, the plugin lets a user audit any website for technical and on-page issues, find broken links, optimize internal linking and track AI visibility from inside the editor. The listing makes the same claim for planning content strategy, clustering keywords by intent and generating JSON-LD schema markup.